After an administrator tightened the team's Claude Code configuration so that writes stay inside the project folders, a developer noticed that Claude no longer moved into separate branch checkouts on request, and leaving one through Claude failed too. He suspected a bug.

The behavior follows from the setting `permissions.blockWritesOutsideWorkingDirectories`. When it's turned on, Claude Code either takes away two built-in tools or rejects calls made to them. The first is `EnterWorktree`, which creates a git worktree or switches into an existing one. The second is `ExitWorktree`, which leaves a worktree session and returns to the original directory. Anyone who sees these tools missing or refused should check whether that setting is on. An administrator planning to enable it should expect this side effect for colleagues who rely on Claude to move between worktrees.